Hosts get restarted now and then at a company whose wine-pairing agent records each diner's tastes in memory stores. The developer wants notes edited mid-session to be uploaded when a container is told to stop.

A Python `EnvironmentWorker` in a self-hosted sandbox for Claude Managed Agents (beta) does this cleanup when its task is canceled: it uploads changed memory files and removes the store directories before exiting. The entrypoint therefore runs the worker as a task and ties the stop signals to cancellation, inside its async `main` function, where `worker` is the `EnvironmentWorker`:

```python
task = asyncio.create_task(worker.handle_item())
loop = asyncio.get_running_loop()
for signum in (signal.SIGINT, signal.SIGTERM):
    loop.add_signal_handler(signum, task.cancel)
with contextlib.suppress(asyncio.CancelledError):
    await task
```

Either `SIGINT` or `SIGTERM` now cancels the task. The `contextlib.suppress` block absorbs the resulting `asyncio.CancelledError`. The file imports `asyncio`, `contextlib` and `signal`.